Marcus has been asked to map out a landscaping company's new site before any pages get written. He needs to decide how the pages fit together, what each one should target in search, and how tracking will be set up.

The `/launch-website` command in the SearchAtlas Toolkit, a plugin on the Claude marketplace, plans a complete new-site launch. The plan covers site architecture, per-page SEO briefs and tracking setup. The briefs include keywords, metadata, schemas and FAQs. The planning is grounded in live SearchAtlas MCP data; the plugin's Searchatlas connector connects to `mcp.searchatlas.com`. Marcus runs:

```
/launch-website
```

This is the planning command. The same plugin has a separate command, `/build-website`, for generating a brand new marketing website from brand vault data.